A shift supervisor finishes a defect write-up, receives a link to the refreshed quality dashboard, and thinks about passing it to a wide group chat.

The reply he gets from the Claude for Manufacturing plugin is designed to make him check first. Every line that reports the URL of the Quality Register, the plugin's live dashboard of nonconformance reports, is followed by this sensitivity line:

> *Internal: it lists customer names and notification deadlines. Check who you share it with.*

It comes after the dashboard line at the end of the run output, whether that line says *Created* or *Updated*. The warning is addressed to the user because sharing is the user's act: the dashboard is private until the user shares it in claude.ai, and no skill shares it or says that it is shared.